Kickoff is on Monday, and a systems project manager would like the team to react to a written draft of the requirements instead of a blank page. Jon Blackwell, Manager of Business Systems at HubSpot, told Anthropic how that works with Claude Cowork, the product that gives Claude access to local files and lets it complete tasks autonomously. The team used Cowork to develop custom document-formatting skills, reusable setups built specifically for how the team works. As a result, a first draft of the Business Requirements Document (BRD) is already built by the first meeting; in Blackwell's words, "the BRD shows up to the kickoff meeting before we do." As the project moves forward, meeting transcripts and new inputs get added to the session, and the document evolves with them.